**Getting Claude to use your own skill through the API**

To have Claude apply your organization's packaged workflow in an API request, upload the package first and point a message at it afterward. The message request carries a reference to the uploaded skill, which is the ID that came back from the upload. In the Anthropic Python SDK, as the Claude Cookbook's October 15, 2025 custom Skills tutorial shows, the upload step is `client.skills.create` and the usage step is `client.beta.messages.create`, whose `container` parameter holds the skill ID.

```python
from anthropic import Anthropic
from anthropic.lib import files_from_dir

client = Anthropic(api_key=API_KEY)
skill = client.skills.create(display_name="Financial Ratio Analyzer", files=files_from_dir(skill_path))

response = client.beta.messages.create(
    container={"skills": [{"type": "custom", "skill_id": skill.id, "version": "latest"}]},
    # ... rest of message parameters
)
```